A former journalist now running communications for a consultancy, Fiona wants the firm's weekly digest to look like a serious broadsheet and nothing like a colorful dashboard. She knows the look but isn't sure how to describe it to Claude.

Claude Academy's example prompt for a company newsletter spells out a British newspaper aesthetic by listing what to avoid and what to include:

```
Go for a British newspaper aesthetic: no gradients, shadows,
rounded corners, or bright colors. Print-like typography with
tight leading. Include institutional publishing elements—standfirsts,
pull quotes with left borders, desk attributions, sourced charts
using Chart.js.
```

A standfirst is the short introduction below a headline, a desk attribution credits the department behind a story, and Chart.js is a charting library. Fiona adds these lines to her request, since Claude may default to more basic formatting without such descriptions.